**Session-scoped vault credentials**

Vault credentials in Claude Managed Agents (beta) are scoped to the session. The `vault_ids` given at session creation apply to every thread, a thread being the separate event stream in which each agent works. To authenticate MCP servers in a multiagent session, include a vault credential for each MCP server that any of the agents uses. In Python:

```python
session = client.beta.sessions.create(
    agent=lead_agent.id,
    environment_id=environment.id,
    vault_ids=[vault.id],
)
```